**`invites.create`, `users.update`, `users.remove`: membership methods in the Claude Admin API**

`invites.create` invites a person to an Anthropic organization by `email`, with a `role`. `users.update` changes the role of someone who is already a member, identified by a `user_...` ID. `users.remove` takes the same kind of ID and removes that member. All three are reached through `client.beta.organization` in the Python SDK, in releases from August 26, 2026 on.

```python
client.beta.organization.invites.create(email="user@example.com", role="developer")
client.beta.organization.users.update("user_...", role="developer")
client.beta.organization.users.remove("user_...")
```